A rough draft for a Model Context Protocol (MCP) change sits in a working group's repository. It has no number, and the group hasn't signed off on it. The working group lead, Olu, assumes he has to settle both matters and move the file before he can ask for early feedback.

For a pre-review, he doesn't. A pre-review is a discussion of a proposal's direction, dependencies and major concerns before it is complete. Its entry in the SEP review queue, which lists specification proposals awaiting review, can link to an early proposal anywhere, such as a working group or extension repository. The proposal does not need a SEP number or the sponsoring group's approval yet.

Olu can link the draft where it is. Formal review is stricter: that entry links to the SEP pull request in the specification repository.